**Worked example: one conversation, from Claude Fable 5.1 down to Claude Opus 5**

A coding assistant on the Claude API runs its first turns on `claude-fable-5-1` and replays each `thinking` block in later requests. It sets `prefix_mismatch_behavior`, which controls the handling of a changed history, to `"error"`. The next request goes to `claude-opus-5` with the same `messages` array. The behavior below is as of 2026-09-03.

**First comes the model check**, which asks whether the reading model can read blocks from the producing model. It runs before the prefix check, which asks whether the conversation preceding a block is unchanged. Claude Opus 5 cannot read Claude Fable 5.1's blocks.

**The unreadable blocks are dropped.** The API leaves them out of this call and does not reject the request. The `"error"` setting has no effect on this outcome: it makes edits to the history loud, but the model check has no error setting. With the beta header on, each dropped block is reported like this:

```
{"type": "thinking_dropped", "reason": "model_binding_mismatch", "path": ...}
```

**The status is 200.** It would also be 200 in `"drop_block"` mode. An upgrade, a round trip back to the first model, and a downgrade combined with an edit return 200 in both modes as well.

**Reversing the direction** changes a different thing. Had the conversation started on Claude Opus 5 and moved up to Claude Fable 5.1, the earlier blocks would be kept and fed to the model. Both requests succeed. The direction of the switch decides only whether the earlier reasoning is used.